An absolute cost taken from an eval harness depends on how that harness counts prompt cache reads and writes, which may not match what the Claude API bills. A developer who wants a sturdier comparison of two model and effort configurations divides one cost by the other, making sure that both figures come from one accounting method. These same-basis ratios hold up better than the absolute amounts.